`'@completion'`, typed with its single quotes, is the argument that makes Anthropic's `ant` CLI (the command-line client for the Claude API) generate shell completion. It takes one more word, the target shell, chosen from `zsh`, `bash`, `fish` and `pwsh`:

```sh
ant '@completion' zsh
ant '@completion' bash
ant '@completion' fish
ant '@completion' pwsh
```

The quotes are part of the recommended form. PowerShell interprets an unquoted `@completion` as a variable and drops it, so the argument never reaches `ant`.